**A plugin's first month, told through its installation settings**

On day one, a platform team in a Claude Enterprise organization created a plugin with the Plugins API, and its first build became the served version. Nobody could use it yet. Serving a version and making a plugin available are separate matters, and the new plugin inherited its marketplace's default installation setting. No one had set that default, so it was `not_available`.

That suited the team, which wanted a pilot first. The enterprise had several linked organizations, so the team created its Enterprise Admin API key in the organization holding the plugin, because `write:plugins` acts only on the organization where its key was created. The team put `read:rbac_groups` on the same key for the group lookup. A second key made in that organization just for the write steps would have worked too.

In week one, the pilot group received its own setting, `auto_install`, while the organization-wide value stayed `not_available`. Only the group's members got the plugin.

In week four, the team set the organization-wide value to `required`. From that moment the plugin no longer inherited the marketplace default. One engineer asked whether that was permanent, and it is not: removing the organization-wide setting sends the plugin back to the default.

The last task was deleting the pilot group's setting. A group's setting replaces the organization-wide value for its members instead of adding to it, so the pilot members would otherwise have stayed on their old value. Had the group been left on `available`, for example, its members would have kept `available` while everyone else had `required`.